Tidying up her Claude account, graduate researcher Nadia deleted a batch of old artifacts. One of them belonged to the news summary that used to refresh on her Android home screen each morning. She assumed that finished the job.

One step remains. The summary was a widget made with Claude for Android, a feature in beta on the Pro, Max, and Ultra plans, and its content came from a scheduled task that Claude set up in the chat. Choosing "Delete widget" from the menu at the top of a widget's page deletes the artifact and usually the task as well. Nadia deleted the artifact somewhere else, so she should also delete its task under Scheduled. A scheduled task keeps running until it's deleted, and each run counts toward her plan's usage limits.